The Enterprise AI Transformation Guide for Retail is a guide published by Anthropic and announced in the claude.com article "How leading retailers are turning AI pilots into enterprise-wide transformation". It identifies three steps that, in Anthropic's account, separate the AI leaders pulling ahead from the laggards. Anthropic says the guide draws on its own work alongside organizations that are seeing measurable return on investment (ROI), and that it documents what those organizations do differently.